**Rollout note: planning Claude for Outlook in a Microsoft 365 organization**

This note lists what an IT team should check before offering Claude for Outlook, the add-in that integrates Claude into the Outlook inbox and calendar.

**Access.** Pro, Max, Team, and Enterprise plans have general availability; the Free plan is excluded. Connecting through a third-party platform is also generally available and lets staff use the add-in without a Claude account.

**Mail hosting and clients.** Mailboxes must be on Exchange Online through Microsoft 365. Leave out mailboxes on Exchange on-premises, Outlook on iOS, Outlook on Android, and perpetual or volume-licensed Outlook 2016 and 2019, since none of them are supported. Perpetual or volume-licensed Outlook 2021 and 2024, Office LTSC included, are untested by Anthropic, and Microsoft's support for Office 2021 and Office LTSC 2021 ended on October 13, 2026.

**Versions to inventory.** At version 137 or earlier of Chrome or Microsoft Edge, Claude in Outlook on the web may fail to search the mailbox, read attachments, or change an open draft. Outlook on Windows shows add-ins with the Microsoft Edge WebView2 Runtime, and the same threshold applies to it.

**Administrator actions.** The Microsoft 365 administrator may need to permit installing store add-ins or deploy the add-in for users. A one-time approval to read the mailbox is also needed for features that reach past the open email, such as triage, search, and free/busy lookups. Some organizations reserve that approval for an administrator.

**Known issue.** Some users were missing chat history and uploaded skills in the Claude add-in after the September and October 2026 Microsoft 365 updates on Windows; Anthropic was working on a solution with Microsoft.